**Filing a firewall change request for an MCP tunnel on Claude Platform. What port, protocol and direction do I write on the form?**

Write port 7844, TCP and UDP, outbound, with the tunnel edge as the destination. That is the path cloudflared uses from your tunnel stack, and a firewall blocking it is one of the common reasons an MCP tunnel won't connect. MCP tunnels on Claude Platform are in research preview.

If the tunnel still fails to connect after the rule is in place, open the cloudflared logs and check the other common cause: a `TUNNEL_TOKEN` that is missing, expired or copied incorrectly.